**Briefing for an Engineering Lead: How the MeetGeek MCP Server Is Put Together**

**Foundation.** The MeetGeek MCP Server, listed in the Claude marketplace, rests on the official MeetGeek API. Through a structured API interface, it lets software reach the meeting intelligence capabilities of MeetGeek.ai, the meeting assistant behind it.

**Deployment and credentials.** Self-hosting and secure operation are the stated design goals. Self-hosting means that the organization using the server runs it. The credential is a MeetGeek API key, and the user is the one who supplies it, so a team planning a deployment needs such a key in hand.

**Surface area.** The server offers eight tools. One group has plain single-word names: `meetings`, `transcript`, `highlights`, `summary` and `insights`. The remaining three have compound names: `meetingDetails`, `teamMeetings` and `uploadRecording`.

**Positioning.** MeetGeek's listing calls the server "a reliable way to embed MeetGeek’s meeting intelligence into enterprise systems, automation pipelines, and AI-driven products." That characterization is the listing's own claim.

**Illustration.** Consider a team building an automation pipeline that runs after its weekly planning meeting. The team hosts the server itself and provides its MeetGeek API key. Going by the tool names, `summary` and `highlights` are the natural candidates for a short recap, while `transcript` corresponds to the full text of the conversation. Whichever tools the team chooses, it is working through a server built on MeetGeek's official API.